**Comparison: Three Reporting Skills in Instagram Insights – Automations.app**

The Claude marketplace lists Instagram Insights – Automations.app as a plugin that analyzes Instagram Insights, the analytics data for Instagram accounts, on behalf of professional accounts. Its coverage includes reach, engagement, retention and follower growth, as well as Reels, Stories and carousels. Three of its skills look at account performance from different angles, summarized here from the plugin's listing.

| Skill | Action | Subject matter |
|---|---|---|
| `instagram-insights-audit` | Audits | Professional account analytics for reach, engagement, content performance and follower growth |
| `instagram-audience-growth` | Reports | Follower growth, audience activity and actionable cohort trends from authorized Instagram Insights |
| `instagram-organic-vs-paid` | Separates | Organic Instagram performance from boosted posts and paid Meta Ads reporting |

Follower growth is where the first two skills overlap. For `instagram-insights-audit`, it is one of four audited areas, sitting beside reach, engagement and content performance. For `instagram-audience-growth`, it is paired with two other audience topics: how active the audience is, and which cohort trends (patterns among groups within the audience) can be acted on.

The third skill draws a different line. Instead of dividing results by measure, `instagram-organic-vs-paid` divides them by origin. Organic performance, meaning results that were not paid for, goes on one side, while boosted posts and paid Meta Ads reporting go on the other.

A question about the account as a whole therefore matches the audit skill, a question about followers matches the audience skill, and a question about paid versus unpaid results matches the organic-versus-paid skill.